Two systems that hold different assets will report different totals, and that difference says nothing about either being wrong. An alts platform, which reports a household's alternative investments, and a custodian such as Schwab are such a pair. For this reason, a mismatch between them is no ground for dropping the alts total from a client review prep doc, and it is not treated as a conflict. Claude receives this instruction from `/pre-meeting`, the meeting-prep skill in Anthropic's Claude for Financial Advisors plugin.